**Q: The weekly digest from Claude Tag got one thing wrong, and there's also a ticket I'd love it to keep an eye on. I didn't set the thing up, though. Do I need to go find whoever did?**

You can handle both yourself. Anyone in the channel can reply under the digest post, either to correct it or to ask Claude to watch one item. Claude includes what you wrote in the next digest. So reply in the thread, state the correction, and name the ticket you want followed. The person who created the routine, the scheduled task behind the digest, doesn't need to be involved.